Marta runs the front office of a small veterinary clinic. She has heard that Claude can work with the inbox and calendar she already has open all day, and she wants an hour of live instruction with a chance to ask her own questions.

Anthropic and its partner Andela scheduled a webinar on that subject, titled "Connectors: put Claude to work in the tools you use every day." The date was set for December 18, 2026, from 10:00 to 11:00 AM PT. It is a 60-minute live session, and live Q&A follows. The topic is connecting Claude to the email, calendar, files and chat that people already use, which covers both tools on Marta's list. The featured speakers are Cory Hymel, Head of Research at Andela, and Ethan Abrams, who works in Customer Success at Anthropic.